Replace IP Allowlist is a beta Organization endpoint in the Claude API that swaps the organization's IP allowlist for a new list in one atomic write. Because it replaces the list rather than adding to it, any ranges missing from the request are removed. The call leaves enforcement alone and turns it neither on nor off.

```
POST /v1/organizations/ip_allowlist
```